**What goes in the first request for Resumable Messages?**

*I want to handle resuming myself in Python. I have no token yet, so what do I send to start?*

The opening request of a Resumable Messages turn (beta) needs three things: the `resumption-2026-10-08` beta header, your user message, and a `resumption` parameter whose type is `enabled`. No resumption token is included yet. The API can return one if the long response pauses.

```python
import anthropic

client = anthropic.Anthropic()

with client.beta.messages.stream(
    model="claude-opus-5-6",
    max_tokens=32768,
    messages=[{"role": "user", "content": "Write a 20,000-word guide to SQL indexes."}],
    resumption={"type": "enabled"},
    betas=["resumption-2026-10-08"],
) as stream:
    response = stream.get_final_message()

print(response.stop_details)
```

In the Python SDK, `betas` carries the header value.